`disabled`, `enabled` and `between_tools` are three `thinking` types that Claude Opus 5.6 and Claude Sonnet 5.6 refuse with HTTP 400. The first turns thinking off, the second sets a token budget through `budget_tokens`, and the third is Claude Sonnet 5.5's thinking-off mode. The `disabled` and `enabled` rejections hold at every effort level and apply on Amazon Bedrock too. Each of these fragments fails on both models:

```json
{"thinking": {"type": "disabled"}}
{"thinking": {"type": "enabled", "budget_tokens": 2048}}
{"thinking": {"type": "between_tools"}}
```